The Claude Team plan for scientists, a discounted Claude Team subscription for verified academic and non-profit research groups, has two seat types. Standard seats cost $0 per user per month. Premium seats cost $15 per user per month, or $180 per user per year with annual billing. These discounted prices last for 12 months from when the group signs up.